**Skipping other teams' instructions in a monorepo**

In a large monorepo, Claude Code may load instruction files written by teams other than yours. It gathers CLAUDE.md files from the working directory and the directories above it at launch, and from subdirectories once Claude works with files there, so several teams' files can end up in one session. To leave the unwanted ones out, use the `claudeMdExcludes` setting.